**Watching tool arguments arrive live in Ruby**

Experienced with the Anthropic Ruby SDK, first time streaming tools. How do I see the input JSON as it's generated, and how do I get the parsed calls afterwards?

**Answer:** Give `client.messages.stream` a `tools:` array and match `Anthropic::Streaming::InputJsonEvent`. Its `partial_json` is the incremental JSON, and its `snapshot` is the full JSON received so far.

```ruby
stream = client.messages.stream(
  model: "claude-sonnet-5-6",
  max_tokens: 1024,
  tools: [GetWeather.new],
  messages: [...]
)

stream.each do |event|
  case event
  in Anthropic::Streaming::InputJsonEvent
    puts(event.partial_json) # Incremental JSON
    puts(event.snapshot)     # Full JSON so far
  else
  end
end

tool_uses = stream.accumulated_message.content.grep(Anthropic::ToolUseBlock)
```

`GetWeather` stands for your `Anthropic::BaseTool` subclass. The final line collects the parsed tool calls from the accumulated message, and `accumulated_message` blocks until the stream has been read to completion.